**Q: First time onboarding someone to a customer-held bucket under Enterprise Frontier Safeguards. Who does the AWS part, us as the platform or them?**

Your customer does. With a customer-held bucket for Enterprise Frontier Safeguards (EFS), the customer runs the Amazon S3 setup file, and only one file qualifies: the one from the Create in AWS step of the **Connect storage** dialog box. Don't point them at the CloudFormation template or Terraform file printed in Anthropic's documentation as something to run. Those copies exist so that the role policies can be reviewed, they contain the placeholder `o-xxxxxxxxxx` instead of Anthropic's AWS organization ID, and a setup made from them fails **Test setup**.